Settle a workspace's data retention setting on Claude Platform first if you intend to bring your own encryption key to it. The setting becomes locked when the key is attached, and there is no detaching the key later. Timing matters for coverage too, since the protection applies to data that is written once the key has taken effect. Both effects come from a single irreversible action, attaching a customer-managed encryption key (CMEK).